**Q: What's the difference between the two ways of asking Salesforce about its schema? I see `/sobjects` and `/sobjects/{type}/describe` and don't know which to call.**

They differ in depth and weight. Per the salesforce-api skill in Anthropic's claude-tag-plugins repository, `GET /sobjects` is the global describe: a lightweight listing of objects with the per-object flags `queryable`, `createable`, `updateable`, `deletable`, `custom` and `searchable`.

`GET /sobjects/{type}/describe` returns the full schema of one object. It includes `fields[]`, where each field has `type`, `length`, `createable`, `updateable`, `nillable`, `picklistValues`, `referenceTo` and `relationshipName`, along with `childRelationships[]` and `recordTypeInfos[]`. That response is heavy, and the skill's advice is to cache it. Call the global describe to learn which objects exist and what they allow, and the full describe for field-level detail.